An exit code of 1 together with `is_error: true` at the end of a `claude -p` or SDK run can mean that auto mode was unable to check an action. Claude Code began ending such runs this way in version 2.1.337. Anyone who does not want an unchecked action to fail the run can set `CLAUDE_CODE_DISABLE_UNCHECKED_ACTIONS_ERROR=1`, which is the opt-out for this change.